**We fire off lots of parallel requests billed to one customer. What happens to the in-flight ones the moment their cap for our app is hit?**

They finish. In Linked billing (beta, Claude Platform), reaching the monthly spend cap that a customer set for your app doesn't interrupt requests that are already running, and the request that pushes spend across the cap is served too. Refusals apply to the requests that come after.

As a result, the month's total can land above the cap. The more requests you have running at once, the larger the overshoot can be, so a highly parallel workload like yours may exceed it by more than one that sends requests one at a time.